At a regional newspaper, the overnight headline-suggestion job has always run under one editor's personal credentials. The developer who inherited it wants the job to have an identity that belongs to no employee.

Claude Platform offers a service account for this, as part of Workload Identity Federation (WIF). A service account is the non-human identity that a federated token acts as, and its ID starts with `svac_`. Create it through the Admin API with `organization_role` set to `developer`. In the Python SDK, using an `org:admin` OAuth token rather than an Admin API key:

```python
import anthropic

client = anthropic.Anthropic()

service_account = client.organization.service_accounts.create(
    name="inference-worker", organization_role="developer"
)
print(service_account.id)
```

The response describes the new account, including its `id`, `name`, `organization_role`, `created_at` and `"type": "service_account"`. A federation rule can then name this account as its target, so the job's tokens act as it.